A chat app hits a brief rate limit on the Claude API, yet its code may never see the error. The reason is that the client library can resend the request on its own: the Anthropic SDKs retry 429 and 5xx responses with exponential backoff, without extra code from the developer. The setting behind this is `max_retries`, and its default is 2. If the 429 came from the usage tier's monthly spend cap, the automatic attempts do not help, since that error continues until access resumes.